**Spot the errors: editing a wiki paragraph about Claude Fable 5.2**

A teammate drafted the paragraph below. It contains four mistakes.

> "On anything AWS, call the model `global.anthropic.claude-fable-5-2`. Microsoft Foundry and Google Cloud each have their own ID. The model accepts images and can return them too. If 128K output tokens isn't enough, add the `output-300k-2026-03-24` header to the request."

**Mistake 1: treating AWS as one platform.** Two AWS routes lead to Claude Fable 5.2. The prefixed ID `global.anthropic.claude-fable-5-2` belongs to Amazon Bedrock (bedrock-runtime). Claude Platform on AWS expects the plain `claude-fable-5-2`.

**Mistake 2: assuming a separate ID per cloud.** Microsoft Foundry uses `claude-fable-5-2`, exactly as the Claude API does. So does Claude Models on Google Cloud, in both its Google managed and its Anthropic managed form.

**Mistake 3: image output.** Claude Fable 5.2 takes text and images as input, but everything it produces is text.

**Mistake 4: the beta header.** The 128K figure is the output ceiling for a synchronous Messages API call to Claude Fable 5.2, and the context window is 1M tokens. The `output-300k-2026-03-24` header is a beta feature of the Message Batches API, where it allows as many as 300k output tokens. The models listed for it are Claude Opus 5.5, Opus 5, Opus 4.8, Opus 4.7, Opus 4.6, Claude Sonnet 5.5, Sonnet 5, Sonnet 4.6, and Claude Haiku 5.5. Claude Fable 5.2 is absent from that list.

**Corrected paragraph:**

> "Use `claude-fable-5-2` everywhere except Amazon Bedrock (bedrock-runtime), which needs `global.anthropic.claude-fable-5-2`. Send text or images and expect text back. Plan for at most 128K output tokens per synchronous Messages API call, because Claude Fable 5.2 is not among the models listed for the 300k batch beta."